"Do not look anything up online" is the last line of the prompt for a brewery's batch-log summarizer. The job involves only the fermentation logs mounted into each run, and the developer would rather switch those abilities off in configuration.

The agent toolset of Claude Managed Agents (beta) can be adjusted tool by tool. In the Anthropic Java SDK, the `BetaManagedAgentsAgentToolset20260401Params` builder accepts repeated `.addConfig(...)` calls, each configuring an individual tool. Web fetch and web search have separate config classes, so disabling both takes two calls.

```java
// On AgentCreateParams.builder()
.addTool(BetaManagedAgentsAgentToolset20260401Params.builder()
    .defaultConfig(BetaManagedAgentsAgentToolsetDefaultConfigParams.builder()
        .permissionPolicy(BetaManagedAgentsAutoPolicy.builder().build())
        .build())
    .addConfig(BetaManagedAgentsWebFetchToolConfigParams.builder().enabled(false).build())
    .addConfig(BetaManagedAgentsWebSearchToolConfigParams.builder().enabled(false).build())
    .build())
```

Set `enabled` to true on `web_fetch` or `web_search` only when the job as described needs the web. A general-purpose or open-ended job keeps them off as well.